A homemade counter tracks jobs for a real-estate photo-captioning service: add one on submit, subtract one on finish. After a crash it drifts, and the developer no longer trusts it. The service runs on Claude Managed Agents (beta) with self-hosted workers, and the platform reports an environment's queue state directly:

```
GET /v1/environments/{environment_id}/work/stats
```

With nothing queued and no worker polling recently, the response is:

```json
{
  "type": "work_queue_stats",
  "depth": 0,
  "pending": 0,
  "oldest_queued_at": null,
  "workers_polling": 0
}
```

Here `depth` counts items waiting to be claimed, `pending` counts items claimed but not yet acknowledged, `oldest_queued_at` is the timestamp of the oldest item in either group, and `workers_polling` counts workers that polled in the last 30 seconds. The developer can read the backlog from this endpoint in monitoring tooling outside the worker host, using the organization API key.